A caller who archives a vault credential through the beta Claude API gets a representation of that credential back, but never its sensitive fields, because those are kept out of responses. Code that handles the reply to `POST /v1/vaults/{vault_id}/credentials/{credential_id}/archive` therefore cannot read a secret from it. The type of this reply from the Archive a Credential endpoint is named `BetaManagedAgentsCredential`, which stands for a credential held in a vault.